**Removing the tunnel**

Tunnel removal is the clean-up step for a Claude Enterprise MCP tunnel, the feature that lets claude.ai custom connectors reach MCP servers through a tunnel stack you deploy. It has a single condition: do it only when you don't need the tunnel anymore. Although clean-up follows verification in the order of a Kubernetes setup, it is not something to run to finish an install that you plan to use.